Input that was cut off partway can pass Zod validation, which means a `betaZodTool` schema alone does not prove that a tool call is complete. In a streaming beta tool runner on Claude's TypeScript SDK, the evidence is the turn's `stop_reason`. A turn holding a `tool_use` block may proceed only on `tool_use` or `pause_turn`. On anything else, such as `max_tokens`, stop before the tool runs, for example with a custom `TruncatedToolInput` error that the retry logic passes straight through.

```typescript
class TruncatedToolInput extends Error {}

const safe = message.stop_reason === "tool_use" || message.stop_reason === "pause_turn";
if (message.content.some((b) => b.type === "tool_use") && !safe) {
  throw new TruncatedToolInput("tool input cut off");
}
```